Before picking a new model ID for a Claude API workload that runs on Claude Opus 4.5, check a data retention requirement. The requirement belongs to Claude Opus 5.6, the model that Anthropic put first when it deprecated `claude-opus-4-5-20251101` on November 23, 2026. An organization able to meet it was told to migrate to `claude-opus-5-6`. One that couldn't was given a second recommended replacement, Claude Opus 5.5, requested as `claude-opus-5-5`.